An amateur sports league app drafts match reports with Claude in Microsoft Foundry, using a deployment hosted on Anthropic. Each league already has a user profile, the record that attributes requests to an end customer, in the company's Claude API organization. The developer is now drafting an email and wonders what to put in it.

The email goes to the Anthropic account team, which handles the link between the organization holding the Foundry resource and the one holding the profiles. It needs two values:

1. The Azure tenant ID of the Foundry resource.
2. The ID of the organization that creates the user profiles.

Sending them isn't the final step. Wait for the account team to confirm the link before shipping the `anthropic-user-profile-id` header, because a request carrying one of those IDs returns a `400` until the link exists.